`ask_user` is a human tool suggested as an extension for the assistant-ui × Claude Managed Agents quickstart in anthropics/claude-quickstarts. It is a custom tool whose card in the chat renders buttons. When the user clicks one, the click supplies the `user.custom_tool_result` answer, by way of assistant-ui's `addResult`. This differs from the app's existing `show_chart` tool, which is answered automatically.